Encrypted prompts, responses, and model reasoning that can't be written to your bucket end up deleted, with no copy sent to storage that Anthropic manages. That is how the Enterprise Frontier Safeguards beta treats Sealed Safety Data on Amazon S3 and on Google Cloud Storage. If an operator on your side spots that writes to the bucket are failing, the step to take right then is to tell your Anthropic account team.